The old files are overwritten when you deploy your own new certificate authority (CA) to a Claude Enterprise MCP tunnel on Docker Compose, yet going back needs them. So save the old `ca.crt` and `ca.key` to your secrets manager ahead of the first attempt, not on later ones, and retain them until the old CA's revocation. From the deployment directory (the first host's, when hosts were added), the commands read and then replace the contents of `data/own-ca/`:

```bash
sudo cat data/own-ca/ca.crt   # save this before the first run only

sudo install -m 0400 -o 65532 -g 65532 /path/to/ca.crt /path/to/ca.key data/own-ca/ &&
  docker compose run --rm -T setup
```